A music teacher juggles private lessons and recital invitations in his Fastmail calendars. He would like Claude to help him look up bookings, add new ones, answer invitations and remove cancelled lessons, and he wants to see whether those actions exist. The Fastmail MCP server in the Claude marketplace offers six calendar tools: `list_calendars`, `search_events`, `compose_event`, `create_event`, `rsvp_event` and `delete_event`. MCP is an open standard for how AI clients such as Claude talk to external data and tools. Fastmail's own example of a calendar request is "what's on my calendar tomorrow?", asked after Claude is pointed at the server. Fastmail says such requests run against the user's real account, which here means the teacher's actual lesson schedule.